To learn whether AI crawlers such as GPTBot, ClaudeBot and PerplexityBot are allowed by a website's robots.txt, and which lines to change, a site owner can use a skill built for that check. It comes with "AEO Skills: AI Visibility Audit and Reports", Atlan's answer engine optimization (AEO) plugin in the Claude marketplace, and its name is `ai-crawler-check`.